# Code review: a hand-written Python pager for List plugins

This function pages through `GET /v1/organizations/plugins` in the Plugins API for Claude Enterprise organizations. The author's own helper, `fetch_page`, sends one request and returns the rows and the response's `next_page` value.

```python
def all_plugins(fetch_page):
    params = {"limit": 1000}
    while True:
        rows, next_page = fetch_page(params)
        yield from rows
        if len(rows) < params["limit"]:
            break
        params["page"] = next_page
```

**The limit is too high.** The maximum for plugins is 100, as it is for installation settings and shares. Only versions and marketplaces allow 1,000. The default is 20 and the minimum is 1.

**The stop condition can lose plugins.** This endpoint might return a short page or an empty page while more pages remain. The end is marked by a `next_page` of `null`.

**The cursor handling is right.** The cursor is opaque, and the code passes it unchanged as `page`. Keep it that way: never parse, modify, or construct it.

```python
def all_plugins(fetch_page):
    params = {"limit": 100}
    while True:
        rows, next_page = fetch_page(params)
        yield from rows
        if next_page is None:
            break
        params["page"] = next_page
```

Rows come out newest first.

**The helper needs rate-limit handling.** A request over a limit returns `429 Too Many Requests`, and `retry-after` gives the seconds to wait before retrying. Log the `anthropic-ratelimit-requests-*` headers as well. On a `429` they describe the limit that refused the request, and on marketplace validation responses they otherwise describe its 10-per-minute limit.

**The loop may be unnecessary.** List iterators in every SDK except PHP already request the next page while `next_page` is set. The CLI does too, except with `--format raw`. PHP and cURL callers request each page themselves.